**When a permission check never fires**

Priya maintains an internal refactoring bot built on the Python Agent SDK (`claude-agent-sdk`). She wants her own code to approve or refuse each file edit, but her checking function never runs for `Write` or `Edit`, and the edits go straight through.

The feature she needs is `can_use_tool`, a field of `ClaudeAgentOptions` that takes an async callback deciding whether a tool call proceeds. Her mistake was listing the same tools in `allowed_tools`. Allow rules approve calls before `can_use_tool` runs, so the tools she wants to gate must stay out of that list.

```python
import asyncio
from claude_agent_sdk import ClaudeSDKClient, ClaudeAgentOptions
from claude_agent_sdk.types import PermissionResultAllow


async def custom_permission_handler(tool_name, input_data, context):
    print(f"Checking {tool_name}")
    return PermissionResultAllow(updated_input=input_data)


async def main():
    # Write and Edit are not in allowed_tools
    options = ClaudeAgentOptions(can_use_tool=custom_permission_handler)
    async with ClaudeSDKClient(options=options) as client:
        await client.query("Update the system config file")
        async for message in client.receive_response():
            print(message)


asyncio.run(main())
```